A prototype search assistant may want old web search output cleared before anyone has picked a threshold or a retention count. Those choices can wait, because unspecified options use their default values. One field naming the strategy is enough in this Python SDK request:

```python
response = client.beta.messages.create(
    model="claude-opus-5-6",
    max_tokens=4096,
    messages=[{"role": "user", "content": "Find recent articles on fusion energy"}],
    tools=[{"type": "web_search_20250305", "name": "web_search"}],
    betas=["context-management-2025-06-27"],
    context_management={"edits": [{"type": "clear_tool_uses_20250919"}]},
)
```

The single-field edit enables tool result clearing, a strategy of the Claude API's beta context editing feature.